**Q: Train score jumped, held-out score stayed flat. All I did was add the product names from the failing examples to my Claude app's system prompt. What went wrong?**

The change memorized the train cases. When you hill-climb a Claude-powered app against an eval (run it, read failures, change something, rerun), pasting specific nouns or phrases from train cases into the prompt is the fastest route to an overfit change: it helps the train split and does nothing on held-out cases.

Write the change so that it describes the failure *behavior*, not the failure *content*. Ask what the app did wrong across those examples, such as answering before checking which product was meant, and add a rule about that behavior with none of the cases' own wording in it.